A line lead notices that one machine on the morning floor view shows no numbers while its neighbors do, and she asks what decides that. In the floor layout used by Anthropic's claude-for-manufacturing plugin, one rule involves each machine row's `Status`, which is `confirmed`, `proposed` or `unmapped`. Only `confirmed` rows draw figures.

Each row also has a `Read` mark, `clear` or `unsure`, and an `unsure` label is never `confirmed`. The `Confirmed at` column gives the day of the person's yes for `confirmed` rows and is otherwise `-`. Two rows from the contract's worked example show the difference in the last three columns:

```
| Puma 7 | DOOSAN-PUMA-07 | Doosan Puma 7 | 0.27,0.64,0.16,0.22 | Cell C | clear | confirmed | 2026-11-10 |
| Bar saw | - | - | 0.77,0.64,0.16,0.22 | Cell D | clear | unmapped | - |
```